**`networking_type` (Claude Compliance API)**

`networking_type` gives the networking mode of an Anthropic-hosted environment. It belongs to the `anthropic_cloud` config summary in environment activities returned by the Claude Compliance API endpoint `GET /v1/compliance/activities`. It takes one of five values: `"limited"`, `"unrestricted"`, `"unspecified"`, `"custom_only"` or `"package_managers_and_custom"`. The last two may appear on older records and are earlier forms of `limited`.

```json
{ "type": "anthropic_cloud", "networking_type": "limited" }
```